The Enterprise Admin Console delivers a Claude Code `hooks` setting to developers' computers (Claude Code 2.1.336 or later), but it doesn't install the program that the hook runs. Installing that program on each computer is a separate step for the organization. Skipping it has a cost when the hook's `onFailure` value is `block`: with the program absent, Claude Code blocks every tool call that the hook matches.